**After the Console step: where a `clid_...` value goes**

A client ID that begins with `clid_` identifies an app integration, the Claude Console registration that lets an iOS or macOS app authenticate to the Claude API with App Attest. To use that ID, the app hands it to a Swift setting:

```swift
.appAttest(clientID: "clid_...")
```

That setting belongs to Claude for Foundation Models, the package where all Swift configuration for App Attest takes place. No attestation code has to be written. Requests must go to `api.anthropic.com`, and Simulator builds authenticate with an API key because they cannot attest. The OS 27 betas are a requirement of the package, and API changes are possible while it remains in beta.